**Prove your domain isn't always part of publishing**

**Prove your domain**, the publishing step where a Linked billing developer adds a DNS TXT record, doesn't appear when the organization's earlier proofs are sufficient. Sufficient means that its proven domains cover the app's homepage and each redirect URI other than local ones (`localhost`, `127.0.0.1`, `[::1]`). Under that condition the redirect URIs also aren't tied to the homepage's domain. Linked billing is offered through Claude Platform OAuth, which is in beta.